Three of the four values check out when the developer of an escape-room hint bot decodes its identity token, but the recipient field names an internal scoring service. The token is a JWT-SVID from Idira Secure Workload Access, which Workload Identity Federation trades for an Anthropic access token.

That field is the `aud` (audience) claim, and it must contain `https://api.anthropic.com`. When it doesn't, request the JWT-SVID with the Anthropic audience. In a Python token provider built on py-spiffe, the audience is a set of strings:

```python
from spiffe import JwtSource

jwt_source = JwtSource()
svid = jwt_source.fetch_svid(audience={"https://api.anthropic.com"})
```

Request that audience alone. A token that also listed the scoring service could be presented to Anthropic by that service. Leaving `audience` out of the federation rule doesn't help, since the rule still checks for `https://api.anthropic.com`.